`Transcript`, `Tool`, `@Generable` and `LanguageModelSession` come from Apple's Foundation Models framework. An app uses them together with Claude for Foundation Models, the beta Swift package that supplies Claude as the model:

```swift
let session = LanguageModelSession(model: model, tools: [FindRestaurantsTool()])
```

Here the session type and the `Tool` protocol that `FindRestaurantsTool` conforms to are Apple's. These names and the rest of the framework surface are described at https://developer.apple.com/documentation/foundationmodels.